**`onCompleteFuture()` in the Anthropic Java SDK**

`onCompleteFuture()` is chained after `subscribe(...)` on the `AsyncStreamResponse` that asynchronous `autoPager()` returns in the Anthropic Java SDK. It provides a future for the end of pagination, to which `whenComplete((unused, error) -> ...)` attaches. A non-null `error` signals that paging through the Claude API results failed, while `null` means the items ran out. This replaces writing an `AsyncStreamResponse.Handler`.

```java
CompletableFuture<BatchListPageAsync> pageFuture = client.async().messages().batches().list();

pageFuture.thenAccept(page -> page.autoPager()
    .subscribe(batch -> {
        System.out.println(batch);
    })
    .onCompleteFuture()
    .whenComplete((unused, error) -> {
        if (error != null) {
            throw new RuntimeException(error);
        } else {
            System.out.println("No more!");
        }
    }));
```